**Q: What operations does Anthropic's beta API offer for agents, and at which paths?**

Anthropic's beta API reference lists six agent endpoints, all under `/anthropic/v1/agents`:

```
POST /anthropic/v1/agents                       Create Agent
GET  /anthropic/v1/agents                       List Agents
GET  /anthropic/v1/agents/{agent_id}            Get Agent
POST /anthropic/v1/agents/{agent_id}            Update Agent
POST /anthropic/v1/agents/{agent_id}/archive    Archive Agent
GET  /anthropic/v1/agents/{agent_id}/versions   List Agent Versions
```

Creating and listing share the collection path and differ by method. Getting and updating share the path that ends in `{agent_id}`, and the update uses `POST`. Archiving is a `POST` to the `/archive` subpath, while an agent's versions are listed with a `GET` on `/versions`.